The address api.pagespool.com is the one that Pagespool for Inkscape connects to. Pagespool for Inkscape is one of two items shown under "What's included" on a plugin listing in the Claude marketplace on claude.com, and the other item is svg-export. Both belong to SVG Logo & Icon Maker, the plugin that gives a user a logo, icon, badge or label as a PNG, PDF or EPS file.